`conversation_id` is a key of the `open_telemetry` option in the Anthropic Python SDK, and it sets the conversation ID for OpenTelemetry tracing. To apply it to a single call, pass it through `client.with_options(...)`, which returns a copy of the client, and chain the request onto that copy. Begin the dict with `**client.open_telemetry`, because the option is replaced as a whole.

```python
message = client.with_options(
    open_telemetry={**client.open_telemetry, "conversation_id": "conv_42"}
).messages.create(
    model="claude-opus-5-6",
    max_tokens=1024,
    messages=[{"role": "user", "content": "Hello, Claude"}],
)
```